**We run multi-agent systems today and are evaluating Anthropic-managed Claude on Google Cloud. Orchestration, memory and sandbox options: what's there, and is there a catch?**

All three areas are covered by Claude Managed Agents on Claude Models on Google Cloud (Anthropic managed), and all are in beta:

* **Orchestration:** multiagent orchestration, along with dynamic workflows and session threads
* **Memory:** memory stores
* **Sandboxes:** cloud sandboxes and self-hosted sandboxes

The catch concerns the self-hosted option. The offering keeps a "Features not supported" list, and its entries on memory stores and on workers are relevant to self-hosted sandboxes. Read those entries before you commit to a design that hosts its own sandboxes, especially one that also depends on memory stores.